A founder building her own coding assistant finds that it handles one-line requests well but stalls on real projects. She wants to know whether another team saw that change with a new model.

Warp's team did, according to Anthropic's Warp case study. Before Claude Sonnet 4, Warp's terminal agent was strong at what the team called "shallow but broad" tasks: translating natural language commands, navigating CLIs and helping developers find the right syntax. With Claude Sonnet 4, the team saw a step-change in coding capability, and the agent could take on full software development lifecycle work: writing code, running tests, reviewing diffs and debugging across a codebase. Zach Bai, Warp's Head of Product Engineering, said, "With Sonnet 4, the thing we built began working in a way it never had before."